`org_hipaa_claude_code_cowork_restrictions_enabled` and `org_hipaa_claude_code_cowork_restrictions_deferred` are Compliance API activity types about the HIPAA configuration for Claude Code (local mode) and Cowork (local mode). The `enabled` type means the configuration was applied to those two products for the organization. The `deferred` type means it was left off for the organization when the configuration launched, and it remains off until it is applied. Both are returned by `GET /v1/compliance/activities`.